**Letting Claude interact with Windows**

For Claude to interact with the Windows operating system, the Claude marketplace offers a plugin that takes the form of an MCP server, a component that here bridges a language model and the OS. The listing describes that purpose directly and carries an "Add to Claude" link. The plugin is named Windows-MCP, and its page is found at claude.com/marketplace/plugins/windows-mcp.